Where does a client look for the error after a Claude Managed Agents session fails terminally? It stops reading the event stream and fetches the session itself with `sessions.retrieve()`, written `client.beta.sessions.retrieve(session.id)` in the TypeScript SDK, then checks the error state there. The signal to take this path is a `session.status_idle` event whose `stop_reason.type` is `retries_exhausted`. The break comes first and the retrieval second.